**Sometimes a Claude Code permission prompt doesn't offer "don't ask again". Is that on purpose?**

It can be. Claude Code 2.1.235 improved permission dialogs so that "don't ask again" is withheld when the contents of the request cannot be fully displayed. If the dialog can't show everything, it doesn't offer that option. The same release made the dialog's display text and its "don't ask again" options always match what a grant would cover, so the wording you read corresponds to the permission you would actually be giving.